A page of chat list results from the Compliance API (Claude Enterprise only) shows that a chat exists and when it was updated, but not what it says. List chats, at `GET https://api.anthropic.com/v1/compliance/apps/chats`, is limited to metadata. The conversation itself, the files attached to it and any inline artifacts (structured documents produced by Claude within the chat) have to be requested one chat at a time. The endpoint for that step is Get chat messages: place the chat's `id` into `/v1/compliance/apps/chats/{chat_id}/messages` and call it with a Compliance Access Key.